**My parents don't speak much English, so I'm curious: can someone talk to bunq support in their own language?**

According to Anthropic's bunq customer story, yes. In 2024 bunq became the first bank to launch real-time speech-to-speech AI translation. Users can speak to support agents in their native language while Finn, bunq's AI assistant, translates the conversation in real time. The bunq app itself is also translated into 38 languages. That figure refers to the app translation; the story gives no separate count of languages for the spoken translation. It says the two features together broke down barriers that had long excluded millions from modern banking services.